Personal Finance bank links started from Claude Desktop or Claude for Android are completed in a browser, where Plaid, the network connecting Claude to banks, opens. If such a link fails, finish the process in the browser that Claude opened, and don't reload Plaid's page. Claude Desktop adds one requirement: that browser must be signed in to Claude with the same account. Personal Finance is in beta on Pro, Max and Ultra plans in the US.